**I assumed the strengths and weaknesses in skill-creator's analysis.json were scored objects, with a number attached to each point. Is that how they work?**

No, they are plain text. In the skill-creator plugin (anthropics/claude-plugins-official), the post-hoc analyzer's `analysis.json` stores `winner_strengths` and `loser_weaknesses` as lists of strings. The first list describes what the winning skill did well, and the second describes where the losing skill fell short. The schema's sample credits the winner with clear step-by-step instructions and a validation script, and faults the loser for a vague instruction and a missing validation script:

```json
{
  "winner_strengths": [
    "Clear step-by-step instructions for handling multi-page documents",
    "Included validation script that caught formatting errors"
  ],
  "loser_weaknesses": [
    "Vague instruction 'process the document appropriately' led to inconsistent behavior",
    "No script for validation, agent had to improvise"
  ]
}
```